An answer can exist inside a company and still be slow to find. It might be in a wiki page, a document, an email chain or a Slack thread, and locating it takes a separate search in each tool, a comparison of what comes back, and some hope that the correct place was checked. Anthropic describes this as costing knowledge workers "hours every week hunting for information scattered across tools." That description appears in the README of Enterprise Search, Anthropic's plugin in the anthropics/knowledge-work-plugins repository on GitHub, as the problem the plugin addresses.